A coffee roastery's owner added a shipping vendor's secret by clicking through the Claude Console, and the subscription agent has been refused by that vendor ever since. The secret is correct. The vendor's client, however, posts it as a form-encoded field.

Environment variable vault credentials in Claude Managed Agents (beta) appear to the agent as placeholders that are replaced with the secret as requests go out, but only in enabled locations. The Console creates them with header injection alone. In a request body the placeholder therefore goes out unchanged, and the vendor answers with its own authentication error.

Either enable body injection in the Console form when creating the credential, or update the existing one:

```json
{"injection_location": {"body": true}}
```

If that form post returns a session token, the token reaches the sandbox unredacted, because substitution is outbound only.